A security engineer changed a credential on his company's bootstrap server (the HTTPS endpoint that returns each user's Claude Desktop configuration). The 24-hour restart window has passed, yet one developer's idle Mac still hasn't relaunched. A long build is running in her Terminal tab.

In Claude Desktop 20.12914.0 or later, the automatic relaunch waits up to six hours for a command in the foreground of a Terminal tab, an upload, unsaved work in an artifact, and an import or export. On a Mac it can wait up to six more hours for a locked keychain. Time the device spends asleep doesn't count, and the changed settings wait as long as the relaunch does.

To skip all of these waits, he can add this to the response:

```json
{ "relaunchEnforcementHours": 0 }
```

That value leaves users no time to finish their work.